Anthropic's Atlassian case study says trust in AI agents is hardest to earn where the work is most valuable: complex, long-running tasks in which a wrong answer compounds the longer an agent works. According to the case study, trust hinges on how agents are deployed, what they can access and what they return. Sherif Mansour, Head of AI at Atlassian, said: "Scale, complexity, and trust seem to be the three biggest themes that keep coming up over and over again."